**Batch API requests are single-shot**

Batch API requests on the Claude Platform are single-shot: there is no tool loop in the middle of a batch. In an agent system, the natural fit is therefore a step such as an initial classification or triage pass, where a fast read of every item decides which ones need the full agent. An insurance claims agent, for example, can batch a short triage prompt over all claims at the 50% batch discount.